**Q: For a terminal demo of Claude Managed Agents, I'd like the agent's words and the names of tools it uses, nothing else. Simple way in Ruby?**

A: Switch on `event.type` with two display branches and a catch-all. The agent's text sits in the `content` blocks of `agent.message` events, and tool-use events carry the tool's name in `event.name`.

```ruby
stream = client.beta.sessions.events.stream_events(session.id)

stream.each do |event|
  case event.type
  in :"agent.message"
    event.content.each { |block| print block.text }
  in :"agent.tool_use" | :"agent.mcp_tool_use"
    puts "\n[Using tool: #{event.name}]"
  else
    # ignore other event types
  end
end
```

The `else` branch absorbs the other event types that the stream delivers. This snippet handles display only. A complete loop also answers tool calls paused with `evaluated_permission == :ask`, breaks on `session.status_terminated`, and breaks on an idle whose stop reason isn't `:requires_action`.